**What is `copyedit_section.md` in the Clinical Trial Forecast skill actually for?**

It is the copy-editing prompt of the Clinical Trial Forecast skill, stored at `clinical-trial-forecast/prompts/copyedit_section.md` in Anthropic's anthropics/life-sciences GitHub repository. The prompt casts Claude as the copy editor for one part of a report and asks for a rewrite that lets a specialist read the part in ten minutes and trust every number.

The file is a template whose placeholders are filled in before use: `{{style_guide}}`, `{{report_kind}}`, `{{indication}}`, `{{asset}}`, `{{audience}}`, `{{title}}` and `{{section}}`. The style guide is inserted at the very top, under this line:

```text
READ FIRST — the style guide below overrides any conflicting instruction in this prompt.
{{style_guide}}
```

Wherever the two disagree, the inserted style guide therefore wins.